**Asking Claude to tell you when another session finishes**

To hear back from a busy Claude Code session on the same machine, describe in ordinary words what you are waiting for, for example "Tell me when the migration session finishes what it's working on". Claude turns that request into a subscription for a one-time idle notice, provided both sessions are on v2.1.236 or later. The subscription may ride along with a message Claude was sending anyway, or it may go out by itself. Either way, the mechanism is the `notify_when_idle` input on the `SendMessage` tool.